**Q: Adding a tracing parameter to the URL broke every request**

Our gateway appends its own query parameter to outbound calls for tracing. Most services don't care, but the Claude Compliance API started failing. Can it tolerate extras?

**A:** It can't. Any query parameter that the endpoint does not define is rejected, whether it is a typo or a deliberate addition. You get a 400 `invalid_request_error` that begins `Unknown query parameter:` and names the parameter, so exclude these calls from the gateway rule. When the name is a near miss, such as brackets where a dot belongs or a missing `[]` suffix, the message also suggests the defined name:

```text
Unknown query parameter: 'created_at[gte]'. Did you mean 'created_at.gte'?
```